**Stating scope to keep Claude Code edits surgical**

Stating scope means telling Claude Code exactly which part of the code it may change. There are two ways to keep an edit surgical, meaning limited to what you asked for. One is to ask for a diff. The other is to spell out the boundary in the prompt, with X replaced by the thing to be changed:

```
only change X
```

In Claude Code, Claude respects scope when the scope is stated, so the limit needs to be written into the request.